Running a terminal script for lab-equipment booking puzzles, Dr. Okafor wants Claude's words on screen immediately and also a clean copy of each part. Her single string variable ends up with reasoning and answer glued together.

The Claude Cookbook's streaming pattern for extended thinking (Claude Sonnet 5.5, Anthropic Python SDK) solves both. It keeps an accumulator string, empties it whenever a `content_block_start` event opens a new block, and on every `content_block_delta` prints the piece and appends it:

```python
current_content = ""
for event in stream:  # stream from client.messages.stream(...)
    if event.type == "content_block_start":
        current_content = ""
    elif event.type == "content_block_delta":
        if event.delta.type == "thinking_delta":
            print(event.delta.thinking, end="", flush=True)
            current_content += event.delta.thinking
        elif event.delta.type == "text_delta":
            print(event.delta.text, end="", flush=True)
            current_content += event.delta.text
```

Because of the reset, `current_content` holds one block's text at a time. For readable reasoning, her request sets `"display": "summarized"` in `thinking`, since Claude Sonnet 5.5 otherwise returns empty thinking text.